During a negotiation with a customer, an estimator has to see precisely how much room is left. If margin were hidden in the material figure, neither the estimator nor their manager could see it. For that reason margin gets a separate line in the cost buildup, added on top according to the configured rules. The requirement is part of `quote-build`, the quoting skill in Anthropic's Claude for Manufacturing plugin.